**`bundle_id` path parameter**

`bundle_id` is the path parameter of Update Bundle, a beta Claude Tag endpoint of the Claude API. It is a string holding the identifier of the Bundle to change, and that identifier starts with `capp_`. It fills the last segment of the URL:

```
POST /v1/organizations/claude_tag/bundles/{bundle_id}
```

Bundles are named sets of access that Claude can use in a Slack channel or workspace.